LIVE and DEAD are the link verdicts in the citation check of the Claude Cookbook's rubric for Outcomes, a Claude Managed Agents beta feature. The grader agent fetches each cited URL with the `web_fetch` tool and marks it LIVE only when the readable page is returned directly. It marks the URL DEAD if the page is a 404, parked, login-walled, paywalled, returns a bot-block or 403, or renders only via JavaScript. Mirrors, reposts and search snippets may not serve as corroboration.